A finance analyst opens the Usage page in Claude Desktop to check estimated spending and finds only token counts. The cost figures were there last week, and the administrator insists that the pricing settings are untouched.

An app update explains it. Claude Desktop v1.44121.1 (2026-09-02) included a breaking change: the managed keys `inferenceModelPricingMultiplier` and `inferenceModelPricing` stopped turning on the Usage page's cost estimate by themselves. From that release they apply only while `inferenceModelPricingEnabled` is `true`, and they are ignored otherwise.

A configuration that sets either pricing key without `inferenceModelPricingEnabled: true` therefore shows token counts only, which is exactly what the analyst sees. The administrator adds `inferenceModelPricingEnabled: true` to the managed configuration and leaves the existing pricing keys in place. The multiplier and model pricing then apply again, and the estimate returns.